The `check` container is where a new pod logs proxy startup errors in a Helm install of a Claude Enterprise MCP tunnel. Proxy errors in general, such as `no route for host` or `refused inner TLS handshake`, appear in the proxy's log. When a fix involves editing a setting, apply the change after the edit. For research preview tunnels, this holds only on release 3.0.0 or later.